A team that wants one Slack conversation to carry its own instructions or connections for Claude can't set that up in a group DM. The same goes for forking a thread, which can't be done from a group DM either. The missing settings have a simple cause: unlike a channel, a group DM has no Configure page in Claude Tag.